At an indie game studio, six narrative designers write character dialogue in the same tool, and the tool long ago created a Claude Platform user profile for each of them. The studio now wants the bill, so the tool's developer sketches a loop that has the studio's admin approve six times.

That loop can't work. Linked billing (beta) connects a customer's Claude organization to one of the app's user profiles, and only one profile can link each organization. Anthropic recommends creating one more profile, for the studio's organization, and linking that one.

The six personal profiles remain useful. Requests that the studio pays for send the studio's profile ID, optionally with an opaque ID for the designer in `metadata.user_id`. Requests that the tool's maker pays for can keep sending each designer's own profile ID.